21 CFR 312.64(b), as quoted in the FDA clinical protocol template of Anthropic's clinical-trial-protocol skill, states: "An investigator must immediately report to the sponsor any serious adverse event, whether or not considered drug related, including those listed in the protocol or investigator brochure and must include an assessment of whether there is a reasonable possibility that the drug caused the event." The template quotes this text in Section 8.3.6, Serious Adverse Event Reporting.